**Q: Which GitHub Actions secrets does the Long-Horizon Coding Agent Demo expect, and where do the values come from?**

The demo in anthropics/riv2025-long-horizon-coding-agent-demo needs five, added under Settings > Secrets and variables > Actions > Secrets. Two of them are credentials of an IAM user for GitHub Actions: `AWS_ACCESS_KEY_ID` holds the access key and `AWS_SECRET_ACCESS_KEY` holds the secret key.

The other three are IAM role ARNs, and each is an output of the CDK deploy. `AWS_AGENTCORE_ROLE_ARN` is the role for invoking AgentCore. `AWS_PREVIEW_DEPLOY_ROLE_ARN` is the role for deploying previews. `AWS_INFRA_DEPLOY_ROLE_ARN` is the role for deploying CDK infrastructure that the agent itself has written.